# Resolving settings on Windows without starting `reg.exe`

On native Windows, an application can keep the TypeScript Agent SDK from launching `reg.exe` while it resolves Claude Code settings. It provides a synchronous callback returning `{ hklm, hkcu }`, each being the string in that hive's policy registry value named `Settings`, or `null` where the hive has none. A callback that throws or returns `undefined` sends the SDK back to `reg.exe`. From Agent SDK v0.3.345 onward, the alpha `resolveSettings()` function accepts this callback as `options.readRegistryPolicy`.

```typescript
import { resolveSettings } from "@anthropic-ai/claude-agent-sdk";

// hklmSettings is the string in the HKLM policy value named Settings
const resolved = await resolveSettings({
  readRegistryPolicy: () => ({ hklm: hklmSettings, hkcu: null }),
});
```